**Tracing plugin code in Slack back to a credential**

Hooks and MCP servers can start running in Claude's Slack sessions because a plugin containing them was added to a Claude Tag Bundle that those sessions use. A Bundle is what gives Claude tools in the channels and workspaces it's attached to. Through the beta Claude Tag API (Claude Enterprise organizations only), that addition takes an Enterprise Admin API key with the `write:claude_tag` scope. A pipeline that hands a team a new plugin holds such a key, so its credential can introduce code into sessions, and few people should have it.